`BetaTelemetryDestinationState` says whether a telemetry destination (an OpenTelemetry destination registered through the Claude API's beta Telemetry Destinations endpoints) receives deliveries. The state is either enabled or disabled. A caller can set either one, and in some cases the API disables an enabled destination on its own.

```
BetaTelemetryDestinationState = BetaTelemetryDestinationStateEnabled or BetaTelemetryDestinationStateDisabled
```